`remote-api-forms`, one of the skills in the Remote.com plugin for Claude, builds and validates request bodies for Remote.com's dynamic JSON-Schema form endpoints. The skill's description calls these endpoints "the schema-first mechanism behind most REST writes." Fetching a form schema is one example of a task for which the skill is meant to be used.